**Q: Can I delete this lifecycle block?**

*Reviewing a colleague's Terraform, I see `create_before_destroy` on an `anthropic_service_account`. Looks like leftover boilerplate to me.*

Keep it if a federation rule targets that account. In the Anthropic Terraform provider, changing a service account's `name` replaces the account, and the Claude API refuses to archive the old account while a federation rule still points at it. With `create_before_destroy = true`, Terraform creates the replacement before it removes the old account.

```hcl
resource "anthropic_service_account" "ci" {
  name        = "research-ci"
  description = "Deploys the research team's agents from CI."

  lifecycle {
    create_before_destroy = true
  }
}
```

Any `anthropic_service_account` named in an `anthropic_federation_rule`'s `target` should carry this block.